`channel_principals` is a mapping in the Claude Tag gateway sample (anthropics/claude-tag-wif-gateway-sample), shown commented out, that is keyed on the identity token's `slack_channel_id` claim. It is possible because a custom endpoint verifies the full token itself and can therefore authorize on any claim. A channel mapping checks neither the agent nor the organization, which makes it the weakest option the sample shows. The subject checks, exact pins under `principals` or an `organization_principals` prefix, are preferred.